Twenty minutes after adding three new analysts to a group in Microsoft Entra, Tomasz, a systems administrator at a logistics company, still sees no trace of them in the company's Claude Enterprise organization. He starts to wonder whether he broke the connection.

His organization uses SCIM directory sync, which automatically adds and removes members based on assignments in the Identity Provider. It is available for Enterprise plans and for Claude Console organizations that have their own parent organization or are joined to an Enterprise parent. Microsoft Entra pushes SCIM changes only every 40 minutes, so a change made in Entra may take a while to appear in Claude or Claude Console. A 20-minute gap falls inside that interval. Tomasz can allow time for Entra's next push, and he can click "Manage SCIM" and view the Directory to see which users have synced so far.